# Troubleshooting early setup of a Claude Enterprise MCP tunnel on Kubernetes

**The tunnel's page in claude.ai has no Connect tokens section.** This is a research preview tunnel. A **Beta** badge or **Beta token** on the page indicates the same thing. Read the procedure for upgrading from research preview before you continue.

**The cosign check confirmed only one or two artifacts.** An MCP tunnel release consists of the Helm chart, the `tunnel-gateway` image, and the `tunnel-client` image, and every one must pass both signature and provenance verification. Do not deploy a release that falls short. Once all three pass, deploy by their digests, or copy the release to a private registry if you use one. One value to compare is `--certificate-identity-regexp`: when the signing identity changes, the MCP tunnel releases page lists the new value.

**Verification passed, but the digests were read from the registry.** A pass doesn't show that the release is current, because older signed releases also clear the signature check. Get the chart version and the three digests, each beginning with `sha256:`, from the MCP tunnel releases page and verify again.

**Forward proxy images come from another release.** If you built images for a forward proxy on a release other than the one you are verifying, build them again on this release.

**The network may be blocking the deployment.** Review three requirements. The firewall must allow DNS and outbound connections on TCP 443 to the required hostnames. If the organization has an IP allowlist, an Owner must add the egress address of the deployment or of its forward proxy. A forward proxy on the network has to be set up ahead of the install.